Claude in Chrome is a browser extension that lets Claude read web pages and interact with them directly. For Claude Cowork users it acts as the bridge to tools that have no connector (a link between Claude and an app), such as internal dashboards, vendor portals and web apps behind a login. One exception applies: Claude in Chrome may not be available on some enterprise plans.